A developer on a game studio's tools team keeps common configuration in a folder and attaches it with `claude --add-dir ./shared`. The folder's settings turn a plugin on, yet the plugin doesn't always load.

Claude Code can read `enabledPlugins`, the setting that switches plugins on or off, from `.claude/settings.json` or `.claude/settings.local.json` in a directory passed with `--add-dir`. Such an entry has three limits:

* It lasts for that session only.
* It has the lowest precedence, so user, project, local, `--settings` and managed values all override it.
* It can be skipped until trust for the directory is saved.

The trust check requires v2.1.319 or later, and answering the prompt `--add-dir` shows doesn't save trust. He should start a session in that directory, accept the workspace trust dialog, and then look for another source setting the same plugin id.